Extended thinking in Claude Code subagents is inherited, not configured separately. A subagent is a specialized AI assistant that handles a task in its own context window, and it takes its extended thinking configuration from the main conversation. Claude Code has no per-subagent thinking setting, so a subagent's definition cannot give it a thinking configuration that differs from the main conversation's.